Two kinds of encrypted upload tend to surprise authors of label rules for Claude Enterprise Inference hooks, where file checks are in beta. An encrypted ZIP file normally gets `not_applicable` in the file frame's `sensitivity_labels.type`, and a PDF that needs no password to open normally gets `found`. Neither one meets the condition of a rule written to refuse files whose Microsoft Purview label couldn't be read. An AI security server that denies `unreadable` has therefore not blocked every encrypted file.